A contractor joins a project that already sends requests to Claude through Google Cloud. She has the repository but no console login yet, and she wants to know whether Google or Anthropic is operating the Claude service behind the app.

The SDK client in the code answers that. Google Cloud sells Claude as two services, and the name of the client class differs between them:

| Client name contains | Service |
|---|---|
| `Vertex`, as in `AnthropicVertex` | Google managed |
| `GoogleCloud` | Anthropic managed |

She searches the repository and finds `AnthropicVertex`. That means the app uses Claude Models on Google Cloud (Google managed), where Google operates the models as part of Agent Platform, formerly Vertex AI. Had the client name contained `GoogleCloud`, the app would be on the Anthropic managed service, where Anthropic operates the Claude API.